**`enum` in a structured outputs schema**

An `enum` in a structured outputs schema limits a value in Claude's response to fixed options. Structured outputs are the Claude API feature, set with `output_config.format`, that makes a response follow a schema. One exception applies: on Claude 5.5 and earlier models, the limit holds apart from capitalization, so the letter case of the returned value isn't covered by it. An `enum` is one of the tools for constraining an answer without a prefill (a final `assistant` message).